**Claude for Government portal: how configuration changes reach devices**

The Claude for Government portal is where administrators set the tenant and organization configuration that governs Claude Desktop, such as available products and features, model access, connectors, usage limits, and a banner message. A change saved there does not have to be pushed to agency devices. Claude Desktop retrieves it from Claude for Government on its own, checking at each launch and periodically while it runs. Each device still needs the one setting that tells the app where to reach Claude for Government.